**Measuring AI adoption without ranking individuals**

Scoring adoption at team level, with no ranking of people, is a commitment the Champion Kit README makes for its Claude Code plugin. Individual guidance goes through `/champion-kit:climb`, where one person's next step is kept between them and the champion. The organization-wide view is an evidence-based score on the steps of AI adoption, delivered as a polished HTML report, `ai-maturity-report.html`, that covers teams and can be shared. The command that produces it is `/champion-kit:maturity`.